To get a single sign-on token printed in your shell for a self-hosted Claude Managed Agents server, run the terminal login command against the server's `https://` address, or against a port forward to `127.0.0.1`, and include the `-print-env` flag. Then prepare a terminal pointed at the server: remove the API key variable and store the token.

```bash
unset ANTHROPIC_API_KEY
export ANTHROPIC_AUTH_TOKEN="<token printed by the login command>"
```